**No drawn charts, no carry-over between conversations**

A tutoring company wants Claude to answer its staff in text they can paste into worksheets, and to stop recalling earlier conversations about other courses. Coordinator Amaia has been asking tutors to type "no charts" every time.

The company's third-party (3P) deployment of Claude Desktop can block both abilities with `disabledBuiltinTools` (since 1.2581.0), the list of built-in tools and rules blocked for Claude. The names aren't obvious: `mcp__visualize__show_widget` is the tool that draws charts, and `mcp__memory` is memory outside Code.

```json
{
  "disabledBuiltinTools": [
    { "tool": "mcp__visualize__show_widget" },
    { "tool": "mcp__memory" }
  ]
}
```

The administrator shouldn't read the list as a switch for everything that runs in the app. It doesn't stop all plugin code or hooks, and a hook's call to a connector is stopped only in Code.